The La Growth Machine extension for Claude gives Claude direct access to the user's data in La Growth Machine (LGM), a multichannel sales outreach platform. According to its Claude marketplace listing, that access lets Claude do five things: list campaigns, analyze performance, explore leads, read conversations and save AI-generated preferences.